A real-estate agency's listing writer runs on an older Claude model through the Claude API. Its developer has an eval, wants lower bills at equal quality, and can't decide which combination to test first.

An eval-driven staircase walk answers this. Arrange model tiers as rows and effort notches, low to high, as columns, and fix a quality floor beforehand. The first cell is the highest cost-plausible new-generation tier at low effort, where cost-plausible means the tier survived a price screen.

Three reasons support that cell. The walk is unambiguous from it, since a pass prunes in one direction and a fail prunes in the other. The probe is budget-bounded, being that tier's cheapest cell. It also begins a regime test: if the whole top row misses the floor, the upgrade is about quality and the savings search ends.